A cleanup ticket lands on the desk of an engineer at a craft brewery whose Claude assistant plans batch schedules. It proposes tightening the key policy, renaming a role and trimming the bucket policy on the Amazon S3 bucket that Anthropic writes into.

None of those edits should go ahead. The bucket serves customer-owned storage, the Enterprise Frontier Safeguards (EFS, in beta) feature that holds a workspace's Sealed Safety Data in the customer's cloud account. Once the bucket and its IAM roles exist, four things stay untouched: the bucket, its bucket policy, its KMS key's policy and the roles. Anthropic checks the setup, and those checks fail when they find a change.

A single exception exists. The customer may set `ReviewExpiryDays`. The engineer can close the ticket's other items as not allowed.